**Keeping injected credentials inside the srt process**

Filtering HTTPS requests and injecting credentials into them requires decrypting the traffic, and Anthropic Sandbox Runtime (srt) does so without exposing an endpoint. No listener and no socket file is created per tunnel, since the HTTP server that receives the decrypted connection is one that never listens. After `filterRequest` and the credential hooks have handled a request, it is re-encrypted and forwarded on a second, certificate-verified TLS connection to the upstream, the only way that this data leaves the SRT process. The option behind this design is `network.tlsTerminate`.